**Q: I'm tired of asking Claude Tag for the same review every week. Can it run on its own?**

Yes. When new documents arrive regularly and the same check applies to each, schedule the review in the Slack channel instead of asking each time:

```text
@Claude every Monday at 9am Pacific, check the shared folder for documents added in the past week, review each against the review checklist, and post the findings here.
```

Include the timezone in the message, as "9am Pacific" does here, since Claude Tag schedules run in UTC. The channel needs a knowledge and docs connection such as Google Drive, Notion, or Confluence, and Claude can reach only what the connected account can see. Scheduled work can be listed or canceled later.